A 500k-token input fits within the context window of nearly every Claude model on Microsoft Foundry, because the available models have a 1M-token window. Two exceptions stop at 200k tokens and could not hold that input. Avoid them for very long prompts: they are the deprecated Claude Opus 4.5 and Claude Haiku 4.5.